Before asking Claude in Slack to search your team's docs, confirm that the channel is connected to the place where those docs live. The check is a question put to Claude Tag in that channel: `@Claude what can you access from this channel?`. Should the source you need, for example Notion, be absent, adding the missing connection is something an admin can do.